An admin tool at a design agency removes retired items through Claude Platform's Compliance API. One removal fails with status 409. The developer added a pause and an automatic second attempt, treating the failure as a passing glitch.

A 409 Conflict means something more specific: the request is at odds with the state the resource is currently in. The Compliance API classes this status as one not to retry until that conflict has been dealt with, so a timer is the wrong tool.

The order of work is to resolve the conflict first and retry second. One example of a resolution is detaching child resources from the resource that the request targets. The agency's tool should stop on 409, show the error to the administrator, and repeat the request only once the conflicting state has been changed.